An animation studio keeps storyboards for an unannounced series next to its everyday script tools, all on Claude Models on Google Cloud (Anthropic managed). To keep an outside dubbing service away from the storyboards, a developer moved them into a second workspace in the same Google Cloud project.

That move tidies things without locking anything. Workspaces within one project keep resources apart, but they place no limit on who can read, use or manage those resources, because IAM (identity and access management) roles are granted for the whole project.

Resources that certain people or services must not reach belong in a separate Google Cloud project. Every project has its own Anthropic organization, so the new one needs the account setup done again, beginning at step 2, which enables the services. The studio then grants the dubbing service roles only on the original project.